A podcast transcription service calls the Claude API over raw HTTP. One request now needs three experimental features at once. The developer's HTTP library appends a separate header line for each value, and she is unsure whether only one will count.

Experimental features on the Claude API are betas, enabled by the `anthropic-beta` header. Several can share a single header, separated by commas:

```http
anthropic-beta: feature1,feature2,feature3
```

Her library's output also works. The Claude API reads every `anthropic-beta` header in a request, so this form is equivalent:

```http
anthropic-beta: feature1
anthropic-beta: feature2
anthropic-beta: feature3
```

The equivalence does not hold everywhere. Claude Models on Google Cloud (Google managed) reads just one such header, so the comma-separated form is the one to use there.